**Coverage of the Zoom plugin's Video SDK API reference**

The Video SDK API reference in the partner-built Zoom plugin (`video-sdk-api.md`, in anthropics/knowledge-work-plugins) covers 38 endpoint operations, 28 path templates and 4 tags. A tag is a named group of operations. Sessions is the largest tag, with 21 operations. Byos Storage and Cloud Recording each hold 6 operations, and Video SDK Reports holds 5.